`created_at`, a string field on each member returned by the Claude Compliance API's List organization users endpoint, records when the user's account was created. It uses date-time format, for example `2025-03-12T18:22:41.123456Z`. The field is not the sort key of the list: members are ordered by the date they joined the organization, ascending.